**Reference Card: Spelling the Advisor Tool in Go**

The advisor tool is one of the Anthropic-defined tools on the Claude API. It is in beta and executes on the server, which means the application declares it and has no `tool_result` to build or send back for it. On the Go side, the work is mostly choosing the right identifiers.

| Purpose | Identifier in the Anthropic Go SDK |
|---|---|
| Method | `client.Beta.Messages.New` |
| Request type | `anthropic.BetaMessageNewParams` |
| Element type of `Tools` | `anthropic.BetaToolUnionParam` |
| Union field for the tool | `OfAdvisorTool20260301` |
| Tool struct | `anthropic.BetaAdvisorTool20260301Param` |
| Constant listed in `Betas` | `anthropic.AnthropicBetaAdvisorTool2026_03_01` |

Two patterns make the table easy to remember. First, the tool's beta status puts the call in the beta namespace, so the method, the request type and the tool union all carry `Beta`. Second, a single date appears in two styles: run together as `20260301` in the union field and the struct, and split by underscores as `2026_03_01` in the beta constant.

`Model` is set twice. On the request type it selects the executor, the top-level model. On the tool struct it selects the advisor. The advisor must be >= the executor, and the API answers an invalid pair with a 400.

```go
response, err := client.Beta.Messages.New(ctx, anthropic.BetaMessageNewParams{
    Model:     "claude-sonnet-5-6", // executor
    MaxTokens: 4096,
    Tools: []anthropic.BetaToolUnionParam{
        {OfAdvisorTool20260301: &anthropic.BetaAdvisorTool20260301Param{
            Model: "claude-opus-5-6", // advisor
        }},
    },
    Messages: []anthropic.BetaMessageParam{ /* ... */ },
    Betas:    []anthropic.AnthropicBeta{anthropic.AnthropicBetaAdvisorTool2026_03_01},
})
```